A novelist's editing app sends the full manuscript to Claude with each question, and later questions reuse the earlier processing. Its developer is curious what is actually kept between calls: a saved copy of the book, or something else.

That reuse is prompt caching on Claude Platform, which is eligible for zero data retention (ZDR), with restrictions for Covered Models. Under ZDR, prompts and Claude's outputs are not stored. Two other things are held in memory: KV (key-value) cache representations of the cached content, and cryptographic hashes. Cache keys come from a hash of the prompt up to the cache control point, so only identical prompts reach an entry.

These items are held for the cache TTL, the entry's lifetime, which is a minimum of 5 minutes (standard) or 1 hour (extended). After expiry they are deleted promptly, though not immediately.